`storage_already_registered` is an HTTP 409 error in the Claude API's beta External Storage endpoints, which handle buckets registered from an organization's own cloud account. It means that the organization already has External Storage for this bucket and has not deleted it. The existing resource can be found by listing the organization's External Storage:

```
GET /v1/organizations/external_storage
```

The error's details use the type `BetaStorageAlreadyRegisteredErrorDetails`.